A startup developer sends every step of her document pipeline to the same model and wonders whether the routine parts need it. The Claude Cookbook guide "Knowledge graph construction with Claude" (March 23, 2026) splits the work between two models in its Python code:

```python
EXTRACTION_MODEL = "claude-haiku-5-5"
SYNTHESIS_MODEL = "claude-sonnet-5-5"
```

Haiku takes extraction, the call made once per document to pull out entities and relations. That work is high-volume and constrained by a schema, so speed and cost count for more than nuance. Sonnet takes entity resolution (deciding which names refer to the same real-world thing) and summarization, because those steps require weighing conflicting evidence across documents. She can divide her own pipeline the same way, by asking which steps are bulk schema-filling and which call for judgment.